**Argument spelling for a streamed Claude request in PHP**

*Someone asks:* I keep guessing at argument names in the Anthropic PHP SDK. Is the token limit written with underscores? And what do I call to get a stream rather than one big reply?

*Reply:* Call `createStream` on `$client->messages`, and write the named parameters in camelCase, so the token limit is `maxTokens`:

```php
$stream = $client->messages->createStream(
    model: 'claude-opus-5-6',
    maxTokens: 64000,
    messages: [
        ['role' => 'user', 'content' => 'Write a haiku'],
    ],
);
```

The returned `$stream` yields events that you loop over with `foreach`. This form needs SDK v0.5.0 or newer; on v0.4.0 and earlier, named parameters throw `Unknown named parameter $model`, and `composer require "anthropic-ai/sdk"` performs the upgrade.